Sign in with Claude is a feature that Anthropic announced in beta for plugins on December 16, 2026. It lets users sign up for a supported plugin, or sign in to one, with their Claude account. On the developer side, it lets the maker of a plugin add Claude as a sign-in option. Plugins are what connect Claude to apps and tools.